**Why a custom class wraps the session**

Resources have to be cleaned up after a Python application finishes using its connection to a Model Context Protocol (MCP) server. This need is the reason Claude Academy's example project for Claude with Google Cloud's Vertex AI does not use the connection object alone. The developer instead writes a wrapper that manages the connection and performs the cleanup automatically. The wrapped object is the client session from the MCP Python SDK, and the wrapper is the custom `MCPClient` class.